Serving both a store's customers and its operators takes two agents in the `anthropics/commerce-agents` design, built as sibling modules that each keep a separate backend, config, skills directory, and set of sessions. They can share a process; the reference file `examples/retail/api/main.py` mounts the two together. The customer-facing one is the shopping agent, whose backend type is `StorefrontBackend`. The operator-facing one is the merchant agent, whose writes are staged as changes for the host to apply and whose backend type is `MerchantBackend`.